An IT manager discovers that colleagues have set up useful AI jobs on their own computers, and she cannot say which exist, what they cost, or whether they ran overnight. ABC Legal, a U.S.-based legal document delivery company, faced this situation, according to Anthropic's August 2026 customer story. Its early agents lived wherever their builders put them, as scheduled tasks on individual desktops. CTO Brandon Fuller wanted them off personal machines so they could run unattended and so he would have a single view of what had been built, what it cost, and whether it ran last night. He deployed Claude Managed Agents, which gave ABC Legal one common deployment structure, shared workspaces, a single audit and billing surface, and always-on agents in the cloud instead of on a person's laptop.